A `/math-proof:siege` run needs three seats filled: one judge, one ordinary worker and one deeper worker for later rounds. Users do not have to write these agents, because they come with the plugin. In Claude Code's agent list they usually appear as `math-proof:math-proof-judge`, `math-proof:math-proof-worker` and `math-proof:math-proof-worker-deep`. Without the plugin prefix, their bare names are `math-proof-judge`, `math-proof-worker` and `math-proof-worker-deep`, the three sub-agents of the math-proof plugin.